**Claude for M365 on a third-party platform: where's the switch to turn off usage events and error reports?**

There isn't one. In third-party platform deployments of Claude for M365, no add-in setting stops usage events or error reports, and that includes deployments you manage from the Enterprise Admin Console.

What an administrator can do is at the network level: block the Sentry host that is listed in the add-in's network allowlist. That measure is partial. Blocking the Sentry host does not stop the crash reports that the add-in sends to Anthropic, so expect those to continue after the block is in place.